**Making a runner VM trust the Agent Proxy**

For a Claude Code self-hosted runner on a Linux VM to trust your self-hosted Agent Proxy, a public beta feature, the file `/etc/ssl/agent-proxy-cas.pem` has to exist. Root produces it by running the runner image's CA `RUN` commands. Before those commands run, put both of the proxy's CA files in `/usr/local/share/ca-certificates/agent-proxy` with mode 644. Run this example, written for Debian or Ubuntu on x86-64, in the directory holding `interception-ca.crt` and `serving-ca.crt`:

```bash
sudo install -D -m 644 -t /usr/local/share/ca-certificates/agent-proxy interception-ca.crt serving-ca.crt
```